Deciding when to summarize older turns of a Claude API conversation means estimating what the next call will carry, which includes the reply just received. Adding `response.usage.input_tokens` and `response.usage.output_tokens` in Python accounts for that, and the sum is compared with a limit close to the real input budget. A second check prevents an empty older part: the conversation must have more turns than are being retained. Anthropic's example keep-tail compaction loop (beta) applies both, with a deliberately low `COMPACT_AT_TOKENS = 2000` so a short conversation compacts.